Priya leads a four-person startup team whose app runs on Convex, and everyone on it writes code with Claude Code. She wants an add-on that brings Convex support into that tool, but she has been burned before by third-party extensions that the vendor never stood behind. Her question is whether Convex itself publishes one.

It does. The plugin marketplace on claude.com lists a plugin named Convex, described as the "Official Convex plugin for Claude Code". The listing's maker field reads "Made by Convex", so the plugin comes from the company whose platform her team already uses. Priya can confirm this at https://claude.com/marketplace/plugins/convex, where the page names the maker and offers a "View source" link to the plugin's source.